In a hobbyist chat server about embedded firmware, a Python bot relays members' questions to Claude and posts the text back. On memory-safety questions it occasionally posts nothing, and members think it's offline.

The bot lacks a branch for refusals, the responses that the Claude API returns when a safety classifier declines a request. With the Anthropic Python SDK:

```python
client = anthropic.Anthropic()

response = client.messages.create(
    model="claude-opus-5-6",
    max_tokens=1024,
    messages=[
        {
            "role": "user",
            "content": "How do I prevent buffer overflows in C?",
        }
    ],
)

if response.stop_reason == "refusal":
    details = response.stop_details
    explanation = details.explanation if details else None
    print(explanation or "This request was declined.")
else:
    for block in response.content:
        if block.type == "text":
            print(block.text)
```

The `if details else None` guard covers a missing `stop_details`, and the `or` supplies fixed wording when `explanation` is empty. Since only the `else` branch loops over `response.content`, partial text from a refusal is never printed.